A user asks a coding agent on `claude-opus-5-6` to run a package's tests, and Claude calls `run_tests`. The application immediately adds a result marked `status: "running"` and sends a request with just these three messages. Claude replies that the tests are running and calls `wait`, which becomes the fourth message. Once the tests end, a fifth message from the `user` role answers `wait` and delivers the test outcome, in a request whose `tools` are unchanged. That five-message sequence is the typical shape of async tools on the Messages API.